**Q: My PowerShell `PreToolUse` hook calls a wrapper script that runs guard.exe on its last line. guard.exe exits with 2, but Claude Code allows the tool call anyway. Should I append `exit $LASTEXITCODE`?**

No. Remove the wrapper instead. In a PowerShell hook on a Windows device running Claude Desktop on 3P, a script whose last line runs a program ends with 0 even when that program exits with 2, and 0 lets the tool call go on. Start the program from the hook's command:

```json
"shell": "powershell",
"onFailure": "block",
"command": "& \"C:\\path\\guard.exe\""
```

Ending the command with `exit $LASTEXITCODE` creates another gap. If the program can't start, that statement exits with 0 and the tool call goes ahead, even with `"onFailure": "block"`.